**Having Claude go back over its own analysis**

Once Claude has run code for a scientific analysis, a user may want Claude to look back over what it did. In Claude Science, which brings research tools to Claude, the feature for this self-check is called the Reviewer. Timing matters, because the review comes after Claude has run code with Claude Science. For example, a researcher who had Claude clean a dataset and make figures could then run the Reviewer on that work.